**Q: Do network settings for Claude Managed Agents go on the agent? I want package managers and MCP servers allowed and can't work out where that belongs.**

They go on the environment. In Python, `client.beta.environments.create` takes a `name` and a `config`, and the `config` holds `"type": "cloud"` together with a `networking` object:

```python
environment = client.beta.environments.create(
    name="build-env",
    config={
        "type": "cloud",
        "networking": {
            "type": "limited",
            "allow_package_managers": True,
            "allow_mcp_servers": True,
        },
    },
)
print(environment.id)  # env_...
```

This example uses `limited` networking with both of the allowances you asked about set to `True`. The returned ID begins with `env_`. Hand it to `client.beta.sessions.create` as `environment_id`, and the session pairs that environment with your agent.